A code reviewer named Tomasz sees a pull request that makes a Zoom meeting bot try joining 40 times, five seconds apart. He suspects this is excessive but wants a reference point. The Zoom plugin in anthropics/knowledge-work-plugins, a partner-built Claude plugin, supplies one in its Meeting SDK Bot (Linux) guide, which recommends a range for each retry setting:

- Join retry attempts (`join_retry_attempts`): 3-10
- Join retry interval (`join_retry_interval_ms`): 30 seconds to 5 minutes
- Reconnect attempts (`reconnect_max_attempts`): 2-5
- Reconnect base delay (`reconnect_base_delay_ms`): 1 to 5 seconds

The join settings cover waiting to get into the meeting, and the reconnect settings cover recovery after a dropped connection. The proposed 40 attempts exceed the upper bound of 10, and a five-second gap falls below the 30-second minimum, so Tomasz can ask for values inside the recommended ranges.